An insurance comparison site written in Go shows a green or red dot for each agent conversation. The color comes from a single field that says why the agent stopped. The developer is preparing to let the agent keep talking while slow quote lookups run, and wonders whether that check still holds.

It doesn't hold alone. In a Claude Managed Agents (beta) session with async tools, reading `stop_reason` (Go, C#: `StopReason`; Java, PHP: `stopReason`) isn't enough to detect a refusal or a failed turn. The client adds two signals. It reads `stop_details` (Go, C#: `StopDetails`; Java, PHP: `stopDetails`) on idle events, and it reads `session.error` events from the stream.

The dot shouldn't treat a `running` session as healthy either. The agent can stop after a refusal or an error while the scripts it wrote stay open and keep the session `running`.